The legal-response skill in Anthropic's legal plugin gives Claude five steps to follow when it detects an escalation trigger, a condition under which a templated reply should not be used:

1. **Stop**: do not generate a templated response.
2. **Alert**: inform the user that a trigger has been detected.
3. **Explain**: describe which trigger it was and why it matters.
4. **Recommend**: suggest the escalation path (senior counsel, outside counsel or a specific team member).
5. **Offer**: provide a draft clearly marked "DRAFT - FOR COUNSEL REVIEW ONLY" instead of a final response.